A linked cloud account is an AWS account or Google Cloud project that a platform has connected to its Anthropic organization. It matters when the platform sends user profile IDs, which identify individual end customers on Claude requests, to Amazon Bedrock or Claude Models on Google Cloud (Google managed). The link is what allows Anthropic to connect those IDs with the user profiles the platform created. Without it, the IDs stay unmatched, and Anthropic programs that apply to a user profile, such as the Cyber Verification Program, have no effect on that account's or project's requests.